**Finding a partner for automated engineering work**

An engineering director at a logistics company wants her team's routine development work to run in the cloud through AI agents, and she wants that setup to get better over time. She starts by browsing partner products on the Claude Marketplace.

One match is Warp. The Claude Marketplace lists Warp in the category Agentic Infrastructure and labels it "Powered by Claude". Its one-line description reads: "Warp helps engineering teams build self-improving cloud software factories with open, flexible infrastructure." A software factory, in Warp's usage, is a set of specialized agents orchestrated to automate engineering workflows. The description addresses both of her wishes: the factories run in the cloud, and Warp describes them as self-improving. The category and label tell her that Warp is infrastructure for agents and that it uses Claude.